**Q: The Claude Code plugin I'm installing has a few settings, and it ships an MCP server with settings of its own. Can I fill these in at install time?**

Use `--config <key=value>` on `claude plugin install`. A plain key sets a `userConfig` option that the plugin declares in its manifest. Each flag sets one option, so repeat it for several.

For the server, write the key as `<server>.<key>`. That form targets a setting that a bundled MCP server declares in its own `user_config`, for a bundle file shipped inside the plugin. It needs Claude Code v2.1.285 or later.

```bash
claude plugin install <plugin> \
  --config <key>=<value> \
  --config <key>=<value> \
  --config <server>.<key>=<value>
```